A marketing lead has an assistant that drafts campaign briefs, and he wonders whether a different underlying model would follow his instructions better. He has no developer to rewire it.

On Dust, an AI agent platform, customers pick the model behind any agent from a dropdown menu, with no code changes. Beneath the interface, each model, Claude included, gets its own prompting and context strategy, so a more capable model does not add complexity for the user. Dust reported one consistent pattern in its comparisons: "Claude consistently stood out on the criteria that matter most: instruction-following, nuanced writing, and reliable tool use." That is Dust's own assessment, published in Anthropic's case study, which does not name the Claude versions compared.